**Bucket and preview variables in the Long-Horizon Coding Agent demo**

`SCREENSHOTS_BUCKET_NAME`, `PREVIEWS_BUCKET_NAME`, `PREVIEWS_CDN_DOMAIN` and `PREVIEWS_DISTRIBUTION_ID` are four GitHub repository variables in Anthropic's archived Long-Horizon Coding Agent demo. All four take their values from the CDK stack outputs. They are set on the target repository during the GitHub setup stage of the deployment checklist for new forks, which is kept in LEARNINGS.md of anthropics/riv2025-long-horizon-coding-agent-demo.